`jsonschema` tags on a Go struct are what the beta tool runner in the Claude API's Go SDK uses to generate a tool's schema automatically. In this struct, the tag marks `city` as required and gives it a description:

```go
type GetWeatherInput struct {
    City string `json:"city" jsonschema:"required,description=The city name"`
}
```

`toolrunner.NewBetaToolFromJSONSchema` takes a tool name, a description and a handler function whose input has this struct type, and produces the tool with its schema.